**Rationing a conversation out of habit**

Yuki, a researcher who writes simulation code, learned early to treat every Claude Code message as scarce. She trims pasted logs to a few lines and abandons sessions mid-task for fear of running out of room.

That level of care is no longer necessary. The context window is the space that holds a session's conversation, and Claude Code compacts the conversation automatically before the window fills. Compaction happens near 400K tokens on most current Claude models, so running out is rare, and Yuki can stay in one session until the task is finished.

One habit remains worthwhile. When she finishes the solver fix and turns to plotting, she runs `/clear`, which starts the conversation over. Clearing between tasks helps because a focused context gets better answers and costs less.